**Getting cited specifics instead of guesses**

Cited dates, dollar figures and recent product launches appear in an agent's company briefing once it can retrieve data, even though the request is unchanged from the tool-less run. Follow-up questions that require cross-referencing send it back for more lookups. Tools are what make the difference for a Claude Agent SDK agent. In Anthropic's Python agent-sdk-workshop guided demo, built on `claude-sonnet-4-6`, yellow `→ calling ...` lines mark each tool use, and this grounded behavior belongs to Stage 1, reached by setting `ENABLE_TOOLS = True` in `config.py`.